Contacting the account team is the step Anthropic gives to a Claude Enterprise customer who finds that a project did not reach the latest version of Claude Security. Such gaps exist because the automatic migration carried over most projects but not all of them, and projects that had been archived were in the group left out. This guidance comes from the November 23, 2026 Claude changelog entry announcing the retirement of the earlier Claude Security version.